Treat `span.model_request_end` as the dependable close signal for previews in Claude Managed Agents event deltas (beta). Normally the buffered `agent.message` replaces a preview first. When a turn errors or is interrupted, that buffered event might never come, yet `span.model_request_end` still arrives. On receiving it, close every preview that its buffered event has not reconciled, since no more deltas are coming for it.